"Building Products on Claude Opus 4.6 — A Customer Success Story with Shortcut and Hex" covers prompting in production from two sides. Anthropic supplies its practical prompting guide for Claude Opus 4.6, intended to help viewers get started. The teams at Shortcut and Hex then contribute their own view, explaining how they think about prompting strategy at scale.